# Lindy's Path with Claude, Stage by Stage

Anthropic's case study of Lindy, an automation platform for creating AI agents, traces the company from its founding vision to its plans. The stages below follow that order.

1. **Vision.** Luiz Scheidegger, Head of Engineering at Lindy, said the vision has always been an AI employee that provides both maximum capability and maximum ease of use.

2. **Challenge.** Lindy had to find a model for agents that could handle ambiguous tasks, make complex tool calls and communicate naturally. Those agents also had to maintain the reliability that enterprise customers demand.

3. **Model adoption.** Claude Sonnet 3.5 became the default model for Lindy's agents. Lindy's team found Claude particularly strong with deeply nested data structures that call for nuanced reasoning. Two areas where other models struggled, calendar handling and natural language conditions, became Claude's strengths.

4. **New features.** Lindy launched two Claude-powered features: Autopilot, which is a native computer use capability, and Agent Builder, which turns simple prompts into agents.

5. **Stated outlook.** The Lindy team said, "We see a future where every professional has AI colleagues that handle the repetitive parts of their job." It described this as not about reducing headcount, but about letting people do work that is more creative, strategic and fulfilling.

6. **Plans.** As Claude's capabilities expand, Lindy plans to create agents that can support entire projects while humans provide direction, creativity and judgment. At the time of the case study, these project-level agents were described as a plan rather than a launched feature.